Giving the LLM a hint about what a linked resource is, for example that `main.rs` is the "Primary application entry point", has a dedicated place in version 2026-07-28 of the Model Context Protocol (MCP) schema. A client can draw on this text to help the model understand which resources are available. The text goes in `description`, an optional field of `ResourceLink`, the content block with `type: "resource_link"`.

```ts
description?: string;
```